Consider an Anthropic organization with 35 members, listed through the Claude Admin API in two ways with a limit of 10. The CLI command `ant beta:organization:users list --limit 10` shows only 10 of them, because there the number caps the results. The Python loop below visits all 35, since the SDK reads the number as a page size and its iterator keeps requesting more pages. The `limit` argument of `users.list` in Python is not a total.

```python
for user in client.beta.organization.users.list(limit=10):
    print(user.email)
```